**Removing a whole RBAC Group from a Claude Enterprise tenant**

Getting rid of an entire RBAC Group through the Claude organization API means sending a DELETE request with the group's ID in the path. For groups that came from an identity provider (source type `"scim"`), the API does not allow the deletion for as long as a directory is connected. The operation is named Delete RBAC Group:

```
DELETE /v1/organizations/rbac_groups/{rbac_group_id}
```